`https://api.anthropic.com/v1/messages` is the URL for creating a message with the Claude Messages API. Anthropic's curl example for the beta endpoint sends three headers: `Content-Type: application/json`, `anthropic-version: 2026-10-21` and `Authorization: Bearer $ANTHROPIC_API_KEY`. The command also passes the curl option `--max-time 600`, and the JSON body follows `-d`.

```bash
curl https://api.anthropic.com/v1/messages \
    -H 'Content-Type: application/json' \
    -H 'anthropic-version: 2026-10-21' \
    -H "Authorization: Bearer $ANTHROPIC_API_KEY" \
    --max-time 600 \
    -d '{"max_tokens": 1024, "messages": [{"content": "Hello, world", "role": "user"}], "model": "claude-opus-5-5"}'
```